**Claude Academy's imaginary two-number embedding model**

The imaginary embedding model in Claude Academy's RAG (retrieval-augmented generation) walkthrough always returns exactly two numbers. The first shows how much a text talks about the medical field, and the second shows how much it talks about software engineering. A medical research chunk gets [0.97, 0.34]: very medical, and somewhat software-related because it contains the word "bug". A software engineering chunk gets [0.30, 0.97]: very software-focused, with some medical score because "infection vectors" has medical connotations.